A TypeScript application that runs against Claude Platform on AWS identifies its workspace to the client it uses. Setting the environment variable `ANTHROPIC_AWS_WORKSPACE_ID` does this outside the code, and passing `workspaceId` to the client constructor does it inside the code. The client that accepts these settings is in beta. Its name is `AnthropicAws`, and it is installed from Anthropic's AWS package for the TypeScript SDK:

```bash
npm install @anthropic-ai/aws-sdk
```